A junior associate at an asset manager hears that management at a company in the portfolio has revised its full-year outlook. His manager also wants different margin assumptions. He wonders whether one Claude command handles both kinds of change, or only reported results.

The `model-update` slash command in the equity-research plugin of Anthropic's anthropics/financial-services repository covers both. Its instruction to Claude is:

```
Load the `model-update` skill and plug in new earnings, guidance, or revised assumptions.
```

Claude first loads the skill that shares the command's name, `model-update`, and then enters the new inputs into the financial model. Three kinds of input are named: new earnings, guidance, and revised assumptions. The new outlook is guidance, and the margin change is a revised assumption. Under the repository's README, the result is staged for human sign-off.